**What can Claude delete in Phished?**

The Phished connector for Claude lists delete tools for several kinds of item in a Phished tenant. For people and structure there are delete-administrator, delete-department and delete-location. Content is removed with delete-landing-page, delete-email-branding-template and delete-button-response. On the configuration side, the tools are delete-smtp-profile and delete-allow-block-list-entry. An activation report is removed with delete-activation-report. Phished's listing in the Claude Marketplace also names two tools for removing recipients, delete-recipient and delete-recipient-by-email. These tools work through the Phished MCP server, which connects Claude directly to the tenant.